**Two sets of instructions disagree on how to continue after a Claude `max_tokens` stop: one from the feature I'm using, one from Resumable Messages. Which wins?**

It depends on whether the request enables Resumable Messages, the Claude Platform beta (header `resumption-2026-10-08`) that continues stopped turns with a resumption token. For a request that enables it, follow the Resumable Messages rules. They replace whatever steps another feature gives for that same stop, so don't try to combine the two procedures. The rules cover only requests with the feature enabled. If just part of your traffic uses it, choose the handling per request.